Testing a booking app, Kenji runs two Code sessions in Claude Desktop on third-party (3P). He wants one logged in to the site as a customer and the other as a shop owner, but both sessions use the same login, so he keeps signing out and in again.

The built-in browser's **Keep cookies** setting, in the **Browser** pane's menu, solves this. The value **Shared** gives Code sessions and tasks the same sign-ins. Two other values exist:

* **Per session**: each Code session keeps its own sign-ins and cookies. Kenji selects this one.
* **Until quit**: the app clears the sign-ins and cookies of Code sessions when it quits.

**Shared** is the default in version 20.10192.0 or later. **Until quit** is the default in a HIPAA-ready organization on the Enterprise Admin Console, and for every user before Claude Desktop 20.10192.0.